**Three kinds of room compared: concierge, creator and cohort**

Among the iOS scenarios that the partner-built Zoom plugin for Claude describes for the Zoom Video SDK, three involve rooms in which controls are tied to particular people. The plugin is published in Anthropic's `knowledge-work-plugins` GitHub repository, and the descriptions come from the iOS High-Level Scenarios page of its `video-sdk` skill. The three differ in who holds the controls and in which technical concern the plugin singles out.

| Scenario | Setting | Controls | Other points named |
|---|---|---|---|
| Concierge mobile sessions | Branded iOS consultation rooms | Role-based controls | Tight user experience around reconnect and network transitions |
| Premium creator rooms | Creator rooms with an audience | Host and moderator controls | Audience visibility rules, hand raise queue, event-driven participant list, speaker highlights |
| Training cohorts | Cohort classes | Facilitator controls | Session templates, multi-scene layout handling, predictable lifecycle cleanup |

On controls, the concierge scenario says only that they follow roles, while the other two name the roles. Creator rooms give controls to hosts and moderators ("Host/mod controls" in the plugin's wording), and training cohorts give them to facilitators.

The technical emphasis also diverges. For a consultation, the plugin points at the network: the interface should handle reconnecting and network changes tightly. For a creator room, it points at the audience, with rules on visibility, a queue for raised hands, and a participant list that is event-driven, meaning it updates in response to events. Speaker highlights accompany that list. For a class, it points at structure: templates define the cohort sessions, layouts are handled across multiple scenes, and cleanup over the lifecycle is expected to be predictable.